Priya runs IT for a small language school, and a contractor has offered to build a program that joins the school's Zoom classes from a Linux server. Before she rents a machine, she wants to know which kind will work.

The partner-built Zoom plugin for Claude, in the GitHub repository anthropics/knowledge-work-plugins, includes a Linux reference for the Zoom Meeting SDK. It lists these system requirements:

- Operating system: Ubuntu 22+, CentOS 8/9, or Oracle Linux 8
- Architecture: x86_64
- Build tools: cmake 3.16+, and gcc/g++ with C++11 support

Priya can choose any of those three operating systems, provided the server is x86_64, which is the only architecture on the list. The contractor then needs cmake at version 3.16 or later and a gcc/g++ compiler that handles C++11.